A solo developer at a property management firm has inherited an assistant made of several helper agents. He suspects some of them could be merged, but he does not know which ones, and he would like to practice before touching the live system.

Anthropic offers a migration kit for this case, introduced in its October 22, 2026 article "Building agents: When to fold subagents into your main agent loop." It is meant for agents built in Claude Platform that include multiple subagents, which are agents with their own context window, tools, and instructions. The kit shows which subagents may make sense to fold into the main agent loop. Its guided workflow identifies the agent's patterns, evaluates alternatives, and verifies the best approach. The kit also includes a demo, so the developer can try it on a mock system first and run it on his own agent afterward.